**Checking a new tool server before Claude touches it**

Priya, a backend developer at a board-game company, has just written her first small program that offers Claude a dice-rolling tool. If the first test fails inside a Claude conversation, she worries that she won't know whether her code or the connection is at fault.

Her program is an MCP server, a program that gives Claude tools it can call. She should test it on its own before involving Claude. Her server is written in JavaScript with the MCP TypeScript SDK and receives each MCP request as a POST to `http://localhost:3000/mcp`. She starts it in one terminal and sends it requests with `curl` from a second one. `tools/list` asks which tools it offers, and `tools/call` runs a tool. These are the same requests Claude sends when it connects and when it uses a tool. Once both answer correctly, she registers the server with Claude Code.